A plugin skill should be invoked by the same name however the plugin was installed. Claude Code 2.1.94, dated April 7, 2026, achieved this for skills declared via `"skills": ["./"]` by dropping the directory basename as the invocation name and using the skill's frontmatter `name`. For output styles shipped in plugins, that release also began supporting a frontmatter field called `keep-coding-instructions`.